**Q: We created a setup token for our Claude Enterprise MCP tunnel, then decided to bring our own certificates to the Docker Compose deployment. Can the unused token just sit there?**

Deal with it before you set up the certificates. For either of the bring-your-own options, your own certificate authority (CA) or your own server certificate, first revoke the setup token and check the tunnel's CAs. Until the token is revoked or expires, its holder can add or revoke a CA on the tunnel.

An Owner revokes it under **Setup tokens** on the tunnel's page. You then print the CA fingerprint of each install of the tunnel, and the Owner compares them with **Certificates** on that page, since revoking a token doesn't remove a CA that it added.